**`CLAUDE_CODE_AUTO_MODE_MODEL` in managed settings**

`CLAUDE_CODE_AUTO_MODE_MODEL` is Claude Code's environment variable for the Auto mode classifier model. When it is set in Claude Code managed settings on a Claude Desktop on 3P device, tasks and local Code sessions use its value in place of `autoModeClassifierModel`, the Claude Desktop key for the same model. Use the same ID in both. Otherwise the device switches to the managed value without warning when it updates to Claude Desktop 5.11492.5 or later. Earlier versions ignore the managed value.